Feedback in Windmill can be given, requested and looked up from a Claude conversation. A user can post feedback or a shoutout, ask for feedback about any person on their team, or search through all the feedback shared so far. Access follows the user's Windmill role and permissions. These capabilities come from the Windmill HR connector, which is listed in the Claude marketplace.